**Q: I ran my first prompt evaluation with Claude and got an average score. Am I done?**

That first average is your baseline score, and one step remains. Step 5 of the prompt evaluation workflow in the Claude Academy course "Claude with Google Cloud's Vertex AI" is to change the prompt and repeat. Modify the prompt, for example by adding more specific instructions, as in this Python template with a new last line:

```python
prompt = f"""
Please answer the user's question:

{question}

Answer the question with ample detail
"""
```

Then run the entire process again: merge your test questions with the new template, send the prompts to Claude, score the responses with the grader and average the scores. The new average shows whether the change improved performance.